**Q: How do I know how many pass/fail flips in my Claude app's eval are just randomness? I'd rather not pay for a separate experiment.**

If you already re-run a no-change control, you get an estimate for free. The control is a run without the candidate change, scored alongside the candidate during a hill-climbing round. It also estimates the same-environment flip rate: how often case results flip when neither the code nor the environment has changed. Those flips are your noise floor. Don't set the keep gate, the threshold a change must clear to be kept, inside that floor, because an effect that small gets kept or reverted largely by chance.